A team running Claude Managed Agents on a self-hosted sandbox will find that skills kept in a GitHub repository's `.claude/skills` directory cannot be loaded. The cause lies one step earlier: `github_repository` resources, which mount a repository on a session, are unsupported in self-hosted sandboxes. Without the mount there is nothing for the platform to scan. Loading skills from a repository requires a cloud sandbox.